An accounts payable clerk retypes invoice figures into the company's ledger system every week, and the HR coordinator in the next office answers the same time-off questions all day. Their manager asks whether either job could be lightened.

Workato customers use Claude for both kinds of work, according to Anthropic's case study on Workato, which connects Claude to business systems. Finance teams validate invoice data and then move approved transactions into their ERP, the enterprise resource planning system, saving hours of manual data entry. The transfer applies to transactions that have been approved. HR departments manage routine requests through the same kind of connection: PTO (paid time off) approvals, onboarding steps and employee data lookups.